Because the full report viewer may not be on disk, the claude-api skill's build-eval workflow tests for the file before generating an eval report. The shell pattern below sets `B` to the full builder, swaps in the lite one if the `[ -f "$B" ]` test fails, and runs Node on the flow's results. Replace `<base directory>` with the path printed as "Base directory for this skill" at load time. The two scripts are `build-report.mjs` and its fallback, `build-report-lite.mjs`.

```bash
R="<base directory>/shared/evals/report"
B="$R/build-report.mjs"; [ -f "$B" ] || B="$R/build-report-lite.mjs"
node "$B" .claude/hillclimb/<flow>/
```